Capital expenditures, acquisitions and other investing are the three rows that lead to Cash from Investing. Immediately below that subtotal, and ahead of any financing activity, comes a `FREE CASH FLOW` line paired with `FCF Margin %`, where FCF stands for free cash flow. This placement is used by the cash flow statement template in Task 2 of the initiating-coverage skill, which is part of the equity-research plugin in Anthropic's financial-services repository.